**Q: My skill for Claude Code has nothing to do with our particular codebase, and I think developers at other companies would like it too. Is committing it to our repo still the way to go?**

A plugin fits that case better. Plugins extend Claude Code with custom functionality and are designed to be shared across teams and projects. Distributing skills through one is the best approach when the skills aren't too project-specific and can be useful to community members beyond your immediate team, which describes yours. Once the plugin is in a marketplace, others can find it and install it for themselves. Committing to `.claude/skills` in your repository is better kept for team standards and skills tied to your own code's structure.